CSR is the sparse format that the scvi-tools troubleshooting guide in Anthropic's bio-research plugin calls the most compatible. Sparse matrix errors in scvi-tools arise from an incompatible sparse format or from a dense array being expected. The guide converts `adata.X` with scipy's `csr_matrix`, or makes it dense only when cells times genes stays under 1e8.

```python
from scipy.sparse import csr_matrix

if hasattr(adata.X, 'toarray'):
    adata.X = csr_matrix(adata.X)

# Or convert to dense if small enough
if adata.n_obs * adata.n_vars < 1e8:
    adata.X = adata.X.toarray()
```